**Q: Hi all! Before I build the C# MCP weather example, I'm curious what the forecast output looks like. Is it a list of objects? Celsius or Fahrenheit?**

It's a single string, and temperatures appear in °F. The `GetForecast` tool in the C# Model Context Protocol (MCP) tutorial weather server writes one block per forecast period: the period's `name`, its `temperature` (read as an integer with `GetInt32()`), its `windSpeed` and `windDirection` on a shared Wind line, and its `detailedForecast`. Blocks are separated by `"\n---\n"`, three dashes on their own line. The `periods` variable comes from `properties.periods` in the National Weather Service forecast response:

```csharp
return string.Join("\n---\n", periods.Select(period => $"""
        {period.GetProperty("name").GetString()}
        Temperature: {period.GetProperty("temperature").GetInt32()}°F
        Wind: {period.GetProperty("windSpeed").GetString()} {period.GetProperty("windDirection").GetString()}
        Forecast: {period.GetProperty("detailedForecast").GetString()}
        """));
```